Custom ICP is a runtime override in the lead-triage skill of Anthropic's Small Business plugin. ICP stands for ideal customer profile, the industry and company size that HubSpot leads are scored against. The skill tells Claude that when the business owner states a profile during a run, for example "focus on SaaS, 10–100 employees", that profile replaces the default of any industry with 1–50 employees. The override applies for that session only.